`AcademyEnrollmentActor` is a type in the Claude API's Academy Enrollments reference, which covers the records of organization members in Claude Academy courses. Its definition names a single variant, `AcademyEnrollmentUserActor`, and lists no alternatives beside it. The reference writes the definition this way:

```
AcademyEnrollmentActor = AcademyEnrollmentUserActor
```